**Do I need a second tag parser for remote sessions?**

*We already read `tags` on chats through the Compliance API. Adding cloud sessions now. What's different, and what can fail?*

Reuse your parser: both remote session endpoints return a `tags` object formatted like a chat's `tags`. In eligible Claude Enterprise organizations, users can tag (with a cost code, for instance) sessions they own that aren't in a project. List entries carry `tags`, and one session's current tags are at `session.tags` in its transcript response from `GET /v1/compliance/apps/sessions/remote/{session_id}/messages`.

The failure to plan for is a 503. When the tags of even one session can't be read, the whole request fails with that status. Retry it with backoff.